A developer testing an email-drafting assistant on Claude Managed Agents asserts that the live text on screen equals the final draft. The test passes most of the time, but occasionally the live text stops short of the ending.

The assertion is stricter than what event deltas (beta) promise. Joining a preview's deltas in arrival order, keyed by `(event_id, index)`, yields a prefix of `content[index].text` in the buffered `agent.message`. It may be shorter than the full text, because deltas might be shed under load.

The test should check for a prefix. In Python, with `message` as the buffered event and `previews` as the app's own map:

```python
preview_text = previews[(message.id, index)]
assert message.content[index].text.startswith(preview_text)
```

For the same reason, the app should send the draft from the buffered message, never from the accumulated preview.